**Q: Quality review flagged our advisor setup ahead of the Claude Fable 5.2 upgrade. Claude Opus 5.5 advises our Claude Fable 5 executor today. Does that pairing survive?**

It doesn't. In the advisor tool, which is in beta, the executor is the model handling your request and the advisor is the model it consults. A Claude Fable 5.2 executor allows exactly two advisors: Claude Fable 5.2 and Claude Mythos 5.2. The rest of the advisors that a Claude Fable 5 executor accepts, Claude Opus 5.5 and Claude Fable 5 among them, produce a 400 error.

Treat the upgrade as two edits made together. When the executor's model becomes `claude-fable-5-2`, change the advisor's `model` to `claude-fable-5-2` or `claude-mythos-5-2`. Claude Mythos 5.2 is available only to organizations verified through Anthropic's verification programs.